**I'm setting up Claude Team for my company but I want to hang on to my own Max subscription for personal projects. Can I have both?**

You can. During the upgrade, the team-creation flow includes an opt-out box labeled "Keep your personal account separate". Check it, and your personal Claude Pro, Max, or Ultra subscription stays active. Watch for the box as you go through the flow, because without it an in-place upgrade to the Team plan automatically cancels an individual subscription bought directly from Anthropic and refunds the unused portion on a prorated basis.